Pasting exported memories from another AI service into Claude does not guarantee that all of them will end up in Claude's memory. Claude may not always manage to incorporate them, because memory imports are an experimental feature that is still being actively developed. Anyone importing on a Free, Pro, Max, Ultra, Team, or Enterprise plan, whether on the web or in Claude Desktop, is subject to this limitation.